The Primary Owner at a nonprofit is about to bring all staff work from claude.ai/design into Claude. Two designers left last spring, and several people keep private drafts. She worries about who ends up with what.

In a bulk move from standalone Claude Design, most projects keep their owner, and private projects stay private. A project whose owner has left goes to an owner of the organization, usually the Primary Owner, so the departed designers' work will likely land with her. Claude shows the recipient a list called "Projects moved to you." Anything that can't move stays in the standalone version, and the results say why; those items should be downloaded before December 14, 2026. The standalone copies of moved projects become read-only for everyone.